**When an MCP server needs a human to sign in or consent**

Some MCP tool calls in beta Managed Agents on Amazon Bedrock stall until someone signs in or consents at a link. The outcome depends on the session. If a `role_actor` created it, or its agent names no gateway that takes a person's token, the call simply returns an error result. If a person created it after signing in through an identity provider (the `person_actor` in `created_by`) and the agent names such a gateway, the request is passed on for that person as an elicitation, carried by the `agent.mcp_elicitation` event.